A `503` from the Claude Tag API (beta, Claude Enterprise organizations only) on a request for a Claude Tag Bundle's repositories or plugins leaves it unclear whether the change was saved. The first step is to read that list again and see what the API stored. Retry only if the change is still needed, and use exponential backoff when doing so. Cap the number of attempts, because some of the causes behind this particular `503` last and won't go away with more retries.